**Reviewing an Okta rule before it goes live**

A reviewer checking Okta federation to the Claude API can ask four questions. Is the service app's exact Client ID pinned? Is the audience pinned? Would custom claims from Okta scope access more finely? Does this app have a rule of its own? Each question corresponds to a recommended way of narrowing a Workload Identity Federation rule, the Anthropic resource that determines which Okta tokens are accepted. The goal is the smallest scope that still serves the use case, and it is expressed in the rule's `match` block through fields such as `subject_prefix` and `audience`.